**Inherited a script with `if key["workspace_id"] is None: label = "Default"`. Was that ever right, and how do I port it?**

It labels Claude Admin API keys, and we're moving it to `2026-10-21`.

**Answer:** It was only partly right. In `2023-06-01`, `workspace_id` held the ID of the key's workspace, but it was `null` for two groups: default-workspace keys and organization-scoped keys. The script labeled both as Default.

Version `2026-10-21` removes the field, and `scope.workspace_id` gives a real ID even for the default workspace. Call List Workspaces with `include_default=true`, pick the workspace whose name is `"Default"`, and store its ID as `default_id`. Then compare:

```python
if key["scope"].get("workspace_id") == default_id:
    label = "Default"
```

Organization keys have no `workspace_id` in `scope`, so they don't match.